To install the Python dependencies for the voice assistant that pairs ElevenLabs with Claude, run `pip install -r requirements.txt` while a virtual environment is activated. Create that environment beforehand with `python -m venv venv` from the directory `claude-cookbooks/third_party/ElevenLabs`. On macOS or Linux, activate it with `source venv/bin/activate`, and on Windows use `venv\Scripts\activate`. These steps belong to the setup instructions of the ElevenLabs <> Claude cookbook in Anthropic's claude-cookbooks repository.